A platform engineer, Sofia, wants a different model to judge whether Claude has finished its work. Her team uses Claude Code's `/goal` command, where the configured small fast model checks a completion condition after each turn, and she assumes there is a switch that affects only that judge.

The control for this is `ANTHROPIC_DEFAULT_HAIKU_MODEL`. Setting it makes Claude Code evaluate goals on the model she names. Its reach is wider than she expects, though. Claude Code reads `ANTHROPIC_DEFAULT_HAIKU_MODEL` everywhere it uses the small fast model, not only for `/goal` evaluation. Once it is set, the `haiku` alias resolves to the chosen model, and session title generation and some other background tasks run on that model too.

Before changing it, Sofia should check whether anyone relies on the `haiku` alias, and pick a model she is content to use for all of those jobs.